**Settings to include**, an option in Claude Desktop's Export Configuration Template window, decides which kinds of device the exported template serves. A template lists manageable settings and holds no values. **Standard Claude Desktop** covers devices that use Anthropic's models through claude.ai. **Third-party inference** covers devices that use the organization's own inference provider. For a fleet containing both kinds of device, keep both selected so that a single template covers them all.